A Claude Sonnet 5.5 thinking block sent from an account that neither produced it nor was linked to the producing account did not cause the request to fail. As described on September 28, 2026, the Claude API removed the block before it reached the model and then completed the request successfully. Blocks from models earlier than Claude Sonnet 5.5 were not affected by this rule.